Whenever Claude refuses a question in a home-repair Q&A service, a wrapper function catches the refusal, picks a different model and sends the whole request again. The maintainer would like to delete that second round trip from the code.

Server-side fallback moves this job to the API. A refused request is retried on another model inside the same API call, and the service receives one response. In the Python SDK, the maintainer calls `client.beta.messages.create` with `fallbacks="default"` and `betas=["server-side-fallback-2026-07-01"]`, using a supported model such as `claude-opus-5-6`.

The feature is in beta on the Claude API and on Claude Models on Google Cloud (Anthropic managed). A refusal can still be the final outcome, so the check for the `refusal` stop reason stays in the code.